**Q: Does it matter whether I say what I'm selling when I ask for a sales tear sheet from the S&P Global plugin?**

It changes the conversation starters, the 2-3 suggested questions at the end of the briefing. The Sales/BD template of the S&P Global tear-sheet skill covers both cases. If you described the product or service you are selling, Claude is told to tailor the starters so that they connect the prospect's priorities to that offering. If you gave no such description, the starters stay grounded in the prospect's strategic themes but are generic in solution framing. In either case they remain tied to what the prospect's leadership is prioritizing.